The drafting reference of the grant-rfp-writer skill, in Anthropic's Small Business plugin, says the realistic honesty failure in a proposal is small and is not a bold lie. It lists five examples:

- "Served over 500 students annually" when the real figure is 380
- A staff bio saying "certified" when the certification lapsed
- A partnership listed before the partner agreed
- A past contract described at a scope slightly larger than it was
- An outcome percentage nobody can source

It adds that every one of these is checkable and that several of them get checked.